**Q: Python Agent SDK: where do sub-agents get registered?**

They go in the `agents` option of `ClaudeAgentOptions`, the object that configures the main agent in the Claude Agent SDK for Python. The value is a dict that maps each sub-agent's name to an `AgentDefinition`. Include `"Task"` in `allowed_tools` as well, because `Task` is the tool the main agent calls to invoke a sub-agent. The Agent SDK workshop's briefing demo registers two of them, shown here with the long strings and tool lists abbreviated:

```python
agents={
    "researcher": AgentDefinition(
        description="Gathers raw information about a company...",
        prompt="You are a thorough research analyst...",
        tools=[...research tools...],
        model="haiku",
    ),
    "fact_checker": AgentDefinition(...),
},
allowed_tools=["Task", ...research tools...],
```

The dict key is the name used at call time, as in `Task(subagent_type="researcher", prompt="...")`.